Why does a field meant to be optional still appear as required in a schema for Claude structured outputs? If the schema came from a Java class through the Claude Java SDK, the reason is that the SDK always marks every property of a class-derived schema as required. An annotation cannot loosen that rule for one field: writing `@JsonProperty(required = false)`, the Jackson setting a developer might reach for, changes nothing, because the SDK disregards the `false`.